**Getting real answers on payroll anomalies**

"Three flags, all look minor, proceed?" is a question that tends to draw an automatic yes. An owner asked about a single employee thinks about that employee and gives a considered reply. Three anomalies in a payroll run therefore call for three separate questions, each stating who, which day and how many dollars, with every answer taken in turn and recorded. Anthropic's Small Business plugin sets this rule for Claude in its payroll-prep skill, under a warning against batching the flag review.